Shutting down a TypeScript client that pairs its own event loop with the Claude Managed Agents (beta) session tool runner involves two separate calls. The runner, created by `client.beta.sessions.events.toolRunner`, is stopped with `runner.abort()`. The event loop's requests are cancelled through a signal: the loop receives `stop.signal` and passes it to each request, and a `finally` block around the `Promise.all` that awaits both tasks calls `stop.abort()`. That `stop` object is created beforehand with `const stop = new AbortController()`.